A research librarian at an agency is getting a replacement laptop and plans to paste her most useful Claude conversations into documents so she doesn't lose them. Claude for Government has a setting for this called **Export and import between computers**. With it on, members export their Claude Desktop data as a zip file on the old machine and import that file on the new one. The zip holds data such as chats, Cowork tasks, files, projects, and memory.

Two cautions apply. The setting is off by default, so the librarian needs an administrator to turn it on before she can export anything. The exported zip file is also not encrypted, which she should keep in mind when deciding where to save it.